A caterer has answered all of Claude's questions about a venue's vendor form and wants the values entered and a chance to check them. In the AI-assisted approach of the `/pdf-viewer:fill-form` command, part of the PDF Viewer plugin in Anthropic's knowledge-work-plugins repository, the last three steps handle this.

Claude calls the `interact` tool with the `fill_form` action, passing a list of field names paired with values:

```
fields: [{name, value}, ...]
```

Next, Claude calls `interact` with `get_screenshot` for each filled page. Finally it shows the caterer the result and asks her to confirm or edit. The screenshots give her visual confirmation that each value landed in the right box, rather than only a message saying the fill succeeded.